Workspace rate limit updates in Claude's Rate Limits API, sent as a `POST` to `/v1/organizations/workspaces/{workspace_id}/rate_limits/{rate_limit_id}` with Admin API credentials, take effect within about an hour. The earlier values continue to limit the workspace's requests until that happens. The update's own response already contains the changes you requested, even in cases where a list request sent immediately afterward still shows the old state.